**Best practices for the riv2025-long-horizon-coding-agent-demo CDK infrastructure?**

Anthropic's archived demo repository lists seven in its infrastructure README:

1. Put configuration in CDK context variables (the values passed with `-c`) instead of hardcoding it.
2. Tag resources; the README says all resources are tagged with Project/Environment.
3. Enable removal protection, meaning a RETAIN policy, for production EFS and ECR.
4. Keep API keys in Secrets Manager and never hardcode them.
5. Turn on Container Insights to get detailed metrics.
6. Set up alarms that monitor resource utilization.
7. Pin the CDK version in package.json.

The removal-protection item is stated specifically for the production file system (EFS) and container image repository (ECR).